`agent_proxy_dangerous_cloud_calls_blocked` is the log line that confirms the cloud call blocks are on in Claude Code's self-hosted Agent Proxy. After you set the `SELF_HOSTED_AGENT_PROXY_BLOCK_DANGEROUS_CLOUD_CALLS` environment variable and restart the proxy, check that the proxy's log has this line with the value you set. If the line is missing, the blocks are off, so update the proxy.